The `from_shared` problem block is how Claude places each problem on a math worksheet in Anthropic's `k12-lesson-differentiation` skill. Problems are pulled one at a time, and a workspace block follows each one:

```json
{"type": "from_shared", "key": "tN", "label": "N"}
```

Here N stands for the problem number. The problem text is identical on the Below, At and Above worksheets and is never re-typed. Since work space after every problem is automatic, the skill's math reference says not to add answer boxes for problems.